**A coworker gets desktop pop-ups from Claude Code and I get silence, with both of us on default settings. I thought "auto" worked everywhere?**

It doesn't. The default for `preferredNotifChannel` is `"auto"`, and its behavior depends on the terminal. Claude Code sends a desktop notification if it detects iTerm2, Ghostty, or Kitty. In Terminal.app it rings the bell character, but only if you have turned Terminal's audible bell off. Any other terminal gets nothing, which may explain your silence.

For an alert that isn't tied to a particular terminal, use the bell, which Claude Code rings in any of them:

```json
{
  "preferredNotifChannel": "terminal_bell"
}
```